**Can I salvage output after `schema_enforcement_failed`?**

*I've been running Claude API integrations for a while and just got a `stop_reason` I hadn't handled: `schema_enforcement_failed`. There's still content in the response. Can I parse what's usable and run the tool calls anyway?*

No. In a Claude API Messages response, `stop_reason` reports why generation ended, and `schema_enforcement_failed` means the output never matched your schema. The correct handling has two parts: discard the output, and run no tools from that response. Put the check ahead of any parsing or tool execution. This TypeScript SDK helper takes the message returned by `client.messages.create` and flags that case:

```typescript
import Anthropic from "@anthropic-ai/sdk";

function mustDiscard(response: Anthropic.Message): boolean {
  // true: throw the output away and run no tools
  return response.stop_reason === "schema_enforcement_failed";
}
```